**Q: My Bundle is attached to a Slack channel, so the channel is the "target". I assume I pass the channel's ID as `target_id` in `anthropic_beta_claude_tag_bundle_target`. Is that right?**

No. In this data source of the Anthropic Terraform provider (`anthropics/anthropic`), `target_id` is never the identifier of the channel or workspace. It takes the identifier of the Bundle Target, meaning the attachment of one Bundle to one Slack channel or one Slack workspace, and that identifier starts with `btgt_`.

Attach Bundle returns the Bundle Target's identifier, and so does List Bundle Targets. The read-only `id` attribute is described the same way: it is the Bundle Target's `btgt_` identifier. The channel's own identifier appears separately in the read-only `slack_channel_id` attribute, which starts with `slch_`.